Restricting a Claude model upgrade to a single folder is a matter of saying so: `/claude-api migrate everything under src/ to the latest Claude Opus model` covers `src/`. Listing filenames narrows the job further, as in `/claude-api migrate apps/api.py and apps/worker.py to the latest Claude Opus model`. To include everything, write `/claude-api migrate this project to the latest Claude Opus model`. Each prompt runs the `migrate` subcommand of the `claude-api` Agent Skill, with the scope given in plain language.